**Q: Hi, new here! I'd love Claude to answer account questions in our channel without being pinged, but not butt into lunch plans. Is there a way to say that?**

There is: instruct Claude Tag right in the channel. Name the messages that should get a reply with no @-mention, and name the ones Claude should stay out of. For example:

```
@Claude remember for this channel: when someone posts an account name or asks about an open item, reply even if nobody tagged you. Stay out of scheduling and social chatter.
```

Claude stores that line in the channel's notes and takes it into account whenever it decides whether to reply. To check it, post one untagged message your line covers and one it excludes, and see which Claude answers.